Omar's genealogy agent on the Claude API sometimes pulls record after record and never commits to a conclusion. He made his code quit after a fixed number of rounds, and those customers now receive an empty report.

What he built is a turn cap: a limit on model calls, enforced by his code. It is a crude stop for an agent loop that never records an answer. Used alone, it ends the task mid-lookup with no answer, which explains the empty reports.

The missing half is a last-call message. One call before the cap, Omar's code should tell the model that its next call is its last. With that message, the model spends its final call recording its best answer instead of starting another lookup. In the Claude Cookbook's latency optimization guide, the loop stops at 16 calls and the message follows the 15th.